Three types of content can sit in one Skill directory, and they do not all reach Claude's context at the same moment. Since Agent Skills are stored as files, Claude can take in each type at its own time, when the need arises, which avoids spending context upfront on material that a task may never use. The term for this staged loading is progressive disclosure.